An Enterprise admin can't use a custom role grant to let a group skip per-task approval of write-capable connector tools in Claude Cowork while the organization-level control is off. The two layers apply together, and whichever is more restrictive takes precedence. The control that role grants can't override is **Allow "Always allow" for connector tools**, listed under **Permissions** in **Organization settings > Cowork**.